Rafael inherited a shell script that changes where his company's Claude traces are delivered. It was written for the direct API and points at `api.anthropic.com`, but his team now uses Claude Platform on AWS, and he needs to know which address belongs in the script.

The operation is Update a Telemetry Destination, in the beta Claude API. A telemetry destination is the OTLP/HTTP endpoint that receives an organization's OpenTelemetry spans, and its ID begins with `tdst_`. On Claude Platform on AWS, the POST request goes to this URL:

```
https://aws-external-anthropic.$AWS_REGION.api.aws/v1/organizations/telemetry_destinations/$DESTINATION_ID
```

The AWS region is part of the hostname, so Rafael sets `AWS_REGION` before the URL is built. The path after the host matches the direct Claude API. Swapping the address is only part of the job, because requests on this platform are signed with AWS SigV4 rather than sent with a Bearer API key.